Whether a user profile ID was supplied changes the value Anthropic must present when assuming the roles on a customer-held S3 bucket for Claude Platform's Enterprise Frontier Safeguards (EFS). The value always begins with `anthropic-efs:` followed by the organization ID, giving `anthropic-efs:${OrganizationId}`. If there is a user profile ID, a colon and that ID are appended, giving `anthropic-efs:${OrganizationId}:${UserProfileId}`. This string is the external ID, which the roles' trust policies check with the `sts:ExternalId` condition key.